NVIDIA OpenShell's supervisor installs the two files of the policy advisor guide at `/etc/openshell/skills/` itself. That installation does not succeed under the OpenShell 0.1.2 docker driver. With that driver the workload runs non-root with no capabilities and cannot be written to, so the guide files never arrive. The `openshell-policy` quickstart in Anthropic's claude-quickstarts repository describes this behavior and cites `ISSUES.md` for it.